Coming back from a break, Gareth finds his Claude Code terminal quiet and the indicator for his long migration run gone. His condition included `or stop after 20 turns`, so he can't tell whether the work succeeded or hit that limit.

The run was a `/goal`, a completion condition that Claude Code keeps working toward across turns. The status check still helps once a goal is over. In the same session, he runs the command with no arguments:

```text
/goal
```

If no goal is active but one was achieved, or ended by its own stop rule, earlier in the session, the status in the terminal shows that goal's condition. It also shows how the goal ended, along with its duration, turn count and output tokens. From how it ended, Gareth learns whether the migration was achieved or stopped at his turn limit.